An operator of a Claude Code self-hosted environment (public beta on Team and Enterprise plans) may want to list every runner, meaning each process that executes cloud sessions on their hosts, and spot those on a different version. The Prometheus series for that job holds a constant `1` and carries `runner_id`, `version` and `client_label` labels: `claude_code_self_hosted_runner_info`. For the number of sessions a runner has in progress, read `claude_code_self_hosted_runner_active_sessions`. The value set with the `--capacity` flag appears as `claude_code_self_hosted_runner_capacity`.